Counting the Compliance Access Keys listed with an organization's effective settings can overstate how many still have access. Deactivated keys are in the list, flagged `is_active: false`, as a record of earlier access. So are keys that hold nothing but `read:compliance_org_settings`, a retired scope that grants no access now; they stay visible for audit and cleanup. Check `is_active` and `scopes` on each entry of `api_keys`, the array in the effective organization settings response of Anthropic's Compliance API.